**The value-creation-plan skill: purpose and shape**

Anthropic's GitHub repository anthropics/financial-services contains a private-equity vertical plugin, and one of its skills is `value-creation-plan`. The skill structures the plan an investor follows after buying a company. It maps revenue, cost and operational levers to an EBITDA bridge, which is the walk from current EBITDA (earnings before interest, taxes, depreciation and amortization) to target EBITDA. It also covers 100-day priorities, KPI targets and accountability frameworks. Its stated uses are planning post-close execution, preparing operating partner materials and building a board-ready value creation roadmap.

Six phrases trigger the skill: "value creation plan", "100-day plan", "post-close plan", "EBITDA bridge", "operating plan" and "value creation levers".

The workflow runs in six steps:

1. Baseline assessment
2. Value creation levers
3. EBITDA bridge
4. 100-day plan
5. KPI dashboard
6. Output

The first step fixes the starting point. It looks at current revenue, EBITDA and margins, at the organizational structure and capabilities, at key operational metrics by function, at the strengths and gaps of the management team, and at any quick wins already identified during diligence.

The last step produces two deliverables. One is a Word document or PowerPoint that holds a one-page executive summary, an EBITDA bridge chart, lever detail at one page per lever, a timeline of the 100-day plan, a KPI dashboard and an accountability matrix showing who owns what. The other is an Excel model that backs the EBITDA bridge. The repository's README states that its agents draft analyst work product for review by a qualified professional and that nothing in the repository is investment, legal, tax or accounting advice.